**Tool names in the response that nobody declared**

A subtitle-fixing service asks Claude to shift the timings in a caption file. Its developer listed a single tool in the request, yet the logs show calls under two unfamiliar names, and her dispatcher flags both as unknown.

Those names belong to Claude's code execution tool. Supplying this one definition is enough:

```json
{
  "type": "code_execution_20250825",
  "name": "code_execution"
}
```

With it, Claude automatically gets a pair of sub-tools:

- `bash_code_execution` runs shell commands.
- `text_editor_code_execution` views, creates and edits files, which includes writing code.

A caption job can use both, with the editor sub-tool writing a Python script and a Bash command running it. The calls appear as `server_tool_use` blocks that the API executes on its side, so the dispatcher has nothing to run and no `tool_result` to send for them. It should recognize both names and let them pass.